**Which field holds the acceptance percentage for Claude Code's tools? I can't spot one in the Claude Code Analytics API response.**

You get counts and compute the percentage yourself. The `tool_actions` object has four keys, for the Edit, MultiEdit, Write and NotebookEdit tools: `edit_tool`, `multi_edit_tool`, `write_tool` and `notebook_edit_tool`. Each reports how many proposals the user `accepted` and how many they `rejected`.

```json
"edit_tool": {"accepted": 45, "rejected": 5}
```

Here 45 of 50 Edit proposals were accepted, or 90%. In Python, with `record` as one item of the response's `data` array:

```python
t = record["tool_actions"]["edit_tool"]
total = t["accepted"] + t["rejected"]
rate = t["accepted"] / total if total else None
```

To get a rate across several records, sum the counts first and divide once.